Page by page, an office manager at a dental practice highlights an equipment lease in a PDF viewer and pastes it into a text file so that Claude can summarize it. Her nephew, who knows Python, offers to automate the copying.

He can borrow the function from the Claude Cookbook guide "Summarization with Claude" (August 7, 2024), which extracts PDF text with the `pypdf` package:

```python
import pypdf

def extract_text_from_pdf(pdf_path):
    with open(pdf_path, "rb") as file:
        reader = pypdf.PdfReader(file)
        text = ""
        for page in reader.pages:
            text += page.extract_text() + "\n"
    return text
```

The `"rb"` argument opens the file in binary mode. `pypdf.PdfReader(file)` creates the reader, and the loop over `reader.pages` appends each page's text plus a newline to one string. Extraction is the first part of the guide's data preparation, and cleaning the text follows it.